Gabriel, who maintains a hotel's front-desk automation, added a small fix: when a click falls off the screen, his code nudges it to the nearest edge. Last week a nudged click hit a taskbar icon nobody meant to press.

For the beta computer toolset (`computer_toolset_20260801`), the Anthropic Python SDK checks the types in a tool's `input`, not the values. Checking values falls to the driver, his `BetaAbstractComputerToolset20260801` subclass. For a coordinate outside the display, he should raise `ToolError` and not clamp it. The same goes for a `duration`, `repeat` or `scroll_amount` that his backend should not honor. The error text goes to the model and the run continues. Below, `on_display` is his own bounds check.

```py
from anthropic.tools import ToolError

def left_click(self, context: BetaToolsetCallContext, input: BetaComputerLeftClickInput) -> None:
    if not self.backend.on_display(input.coordinate):
        raise ToolError("Coordinate is outside the display.")
    self.backend.click(input.coordinate, input.text)
```